After three rounds of typing "This isn't working" into Claude Code, a data analyst fixing a reporting script is no closer to a solution and is getting annoyed. Anthropic's agentic coding guide describes this problem as the context gap. Vague reports such as "This isn't working" or "The button is too big" give the AI nothing to work with, and the guide says they lead to wasted iterations and frustrated debugging sessions. Its suggestion is to err on the side of over-sharing context with Claude and to provide clear, actionable feedback. For the analyst, that means pasting the full error message, describing the environment, stating expected versus actual behavior, and including the relevant files.